`Image` is one of the interface elements that a Claude Code mod can draw. A mod builds its interface from elements such as text, boxes, buttons and fields, and `Image` is the one that draws a PNG or raw pixels. It draws in the terminal and in the Desktop app. In the terminal, the picture appears only in kitty 0.28 or later, Ghostty, and iTerm2 3.5 or later (iTerm2 needs Claude Code v2.1.305 or later). Other terminals show the element's `alt` text, dimmed, where the picture would be.